On the hosting platform where a freelance developer deploys his recipe tool, connections cannot stay open for long. Whenever his server asks the user a question mid-task and waits for the reply, the open connection becomes the weak point.

His server uses the HTTP transport of the Model Context Protocol (MCP). In the older workflow, the server opened an SSE stream, sent its question on it, and later delivered the tool call result on that same stream. SSE streams cause problems in many environments that cannot support long-lived connections. Multi Round-Trip Requests, from MCP proposal SEP-2322 (created 2026-02-03, status Final), reduces the HTTP transport's dependence on SSE streams, which fits his hosting limits. The proposal speaks of reducing that dependence, not of removing SSE. For exact requirements he should read the current MCP specification and its changelog.